**Surely every Claude request has an API key behind it? My per-key usage report has a row where the key is null.**

Some requests are made without one. The beta Usage and Cost Analytics API reports `api_key_id: null` for requests that used no API key, such as those made from the Claude Console or with a Workload Identity Federation token, which is a short-lived token used in place of a long-lived key.

A null key doesn't have to mean an unknown caller. The `actor` dimension records who a request is attributed to, and for a Workload Identity Federation token the `actor` is the service account the token acts as. Add `actor` to `group_by[]` alongside `api_key_id` to split that row by identity.